Oksana, an engineering lead at a publishing house, wants to know what will happen, step by step, before she lets a junior developer use a guided tool to connect their manuscript tracker to Claude.

In the MCP Server Dev plugin from the Claude plugin marketplace, the core and entry skill is `build-mcp-server`, which helps build an MCP (Model Context Protocol) server. It follows a structured five-phase workflow:

1. It interrogates the use case.
2. It recommends a deployment model.
3. It selects a tool-design pattern.
4. It picks a framework.
5. It scaffolds the project.

Code generation comes last, after the questions about the use case and the three design choices. Oksana can tell her developer to expect questions about the manuscript tracker first, and to start with `/mcp-server-dev:build-mcp-server`.